**Q: Our teams are split across AWS, Google Cloud and Microsoft. Which of them can standardize on Claude Fable 5.2?**

All of them. Claude Fable 5.2 (`claude-fable-5-2`) is offered on these platforms:

- the Claude API
- Amazon Bedrock, through the `bedrock-runtime` endpoint
- Claude Platform on AWS
- Claude Models on Google Cloud (Anthropic managed)
- Claude Models on Google Cloud (Google managed)
- Microsoft Foundry

On the Claude API, there is no access approval to obtain before using it. The model ID is `claude-fable-5-2` everywhere except Amazon Bedrock. Bedrock teams send an inference profile ID, such as `global.anthropic.claude-fable-5-2`, to `bedrock-runtime`, which is the only Bedrock endpoint that serves the model.